The authorization token of each server listed in `mcp_servers` is the one part of that field allowed to vary within a message thread, a beta feature in which the Claude Messages API briefly stores a conversation. One request can carry an old token and the next a new one, and no `thread_fingerprint_mismatch` results. Everything else in `mcp_servers` is fixed for the whole thread, so changing it returns that 400 error and requires a new thread created with the full conversation.